A recipe chatbot sends the same long block of kitchen guidance to Claude on every turn. Its developer, working in Java, wants diagnostic information about caching from one turn to the next, but his first attempt fails to compile: passing a bare `null` as the previous message id is ambiguous.

Cache diagnostics, a non-beta feature of the Claude API Java SDK, is switched on for the first turn like this:

```java
.diagnostics(DiagnosticsParam.builder().previousMessageId((String) null).build())
```

The `(String)` cast is required, since it removes the ambiguity. On later turns he supplies the id of the previous message, held here in `previous`:

```java
.diagnostics(DiagnosticsParam.builder().previousMessageId(previous.id()).build())
```

The block to be cached, the kitchen guidance, is marked with `CacheControlEphemeral` from `com.anthropic.models.messages`. The requests go through `client.messages()`.